**Building the URL for a Claude batch on Google Cloud**

A project, a location and a workspace ID all go into the URL path when a batch of Claude requests is submitted through Google Cloud, so the example request sends no workspace header. The segments run in this order: `projects/$ANTHROPIC_GOOGLE_CLOUD_PROJECT`, `locations/global`, `workspaces/$ANTHROPIC_GOOGLE_CLOUD_WORKSPACE_ID`, then `invoke/v1/messages/batches`. Placed after `https://claude.googleapis.com/v1/`, they give the full address:

```
https://claude.googleapis.com/v1/projects/$ANTHROPIC_GOOGLE_CLOUD_PROJECT/locations/global/workspaces/$ANTHROPIC_GOOGLE_CLOUD_WORKSPACE_ID/invoke/v1/messages/batches
```

Posting to it performs Create a Message Batch on Google Cloud (Anthropic managed).